The maker of a beekeeping log agent turned on history reuse for the stronger model that reviews hive treatments. The headline token totals look the same as before, and she can't tell whether anything changed.

She set `caching` on the advisor tool (Claude Messages API, beta header `advisor-tool-2026-03-01`), which caches the advisor model's transcript within a conversation. Top-level `usage` fields cover only the executor, the model doing the main task, so the evidence is in the `advisor_message` entries of `usage.iterations`. In Python, with `usage` holding the response's parsed JSON usage object:

```python
for entry in usage["iterations"]:
    if entry["type"] == "advisor_message":
        print(entry["cache_read_input_tokens"])
```

The value becomes non-zero on the second and later advisor calls in the conversation. Each advisor prompt is the previous one plus one appended segment, so the prefix stays stable and the next call can read it from cache.